**Could someone show a complete Anthropic federation rule for GitHub Actions runs on our `main` branch?**

This Workload Identity Federation rule, which controls the workflow runs that can authenticate to the Claude API, covers that case:

```json
{
  "name": "gha-main",
  "issuer_id": "fdis_...",
  "match": {
    "subject_prefix": "repo:your-org/your-repo:ref:refs/heads/main",
    "audience": "https://api.anthropic.com",
    "claims": {
      "repository_owner": "your-org"
    }
  },
  "target": {
    "type": "service_account",
    "service_account_id": "svac_..."
  },
  "workspace_id": "wrkspc_...",
  "oauth_scope": "workspace:developer",
  "token_lifetime_seconds": 600
}
```

The `match` block checks GitHub's identity token in three ways: a prefix of the `sub` claim, the audience, and the `repository_owner` claim. The `issuer_id` refers to your registered GitHub issuer, and `target` names the service account. This example sets the scope to `workspace:developer` and the token lifetime to 600 seconds. Replace the organization, repository and `fdis_`, `svac_` and `wrkspc_` placeholders with your own values.